A movie review containing "The main actor really killed it!" was classified ALLOW by `claude-haiku-5-5`, and so was a comment thanking someone for helpful information. A threat against a user and their family received BLOCK, as did a claim that 5G is used to control people. These four verdicts came from general guidelines that block promotion of violence, illegal activities or hate speech, explicit sexual content, and harmful misinformation or conspiracy theories. The Python loop that produced them calls the classifier function `moderate_text` on each comment in the Claude Cookbook recipe "Building a moderation filter with Claude" (March 3, 2024).